Three model names appear in each request from a fantasy-football lineup assistant: the main one, one it consults for advice, and one held in reserve. The developer upgrades only the main model, from Claude Sonnet 5.6 to Claude Opus 5.6, and leaves Sonnet names in the other two spots.

Both of those spots belong to beta features with their own limits on Claude Opus 5.6:

* **Advisor tool (beta):** the advisor must be a supported one. The API rejects Sonnet models, Haiku models and Opus models before Claude Opus 5.
* **Fallback models (beta):** the `fallbacks` list (`Fallbacks` in C# and Go) may name only permitted fallback models.

A request that breaks either rule can return a 400 error. The developer should replace the Sonnet advisor with a supported advisor, and replace the Sonnet fallback with a model permitted as a fallback for Claude Opus 5.6.